**Q: Hi, new estimator here. We have Fusion but nobody has entered our feeds and speeds anywhere. Will quote-build still give us solid cycle times?**

It will not treat them as solid. The `quote-build` skill in Claude for Manufacturing takes cutting data from one of two places in the Plant context's `### Machining data` section. One is a `Cutting data` table with the columns Material, Tool class, SFM, Chip load ipt and Basis. The other is a line naming a tool library:

```
Fusion tool library: <name>
```

With neither present, the CAM path runs on library feeds, so every operation is marked `fusion_default` and sits at rung 4, the lowest rung of the skill's hours ladder. The skill's other way of deriving hours from geometry, the feature path, cannot compute a cut time at all without cutting data.